**Permissions for working with Zoom meetings**

Creating or updating meetings that belong to any user through the Zoom REST API takes the OAuth scope `meeting:write:admin`. Creating or updating meetings without that reach to any user is covered by `meeting:write`, and an app that just reads meeting data asks for `meeting:read`. The Zoom plugin in Anthropic's knowledge-work-plugins repository includes all three in its authentication-flows guide's table of common scopes.